An education startup grades students' graph-reading worksheets with Claude Opus 5.5 at `low` effort on Claude Managed Agents. The team gave it a stronger model to call for help, expected better marks, and saw no improvement.

The Managed Agents advisor makes a second model available to the executor, the model doing the task, but configuring one does not ensure it gets used. Anthropic saw this on Chartography, a 100-question chart-reading benchmark. Claude Opus 5.5 at `low` consulted its Claude Fable 5.1 advisor on just 1 of 300 tasks across three runs. Its scores with the advisor configured were 59, 63 and 63, while three runs without one scored 70, 68 and 68. The startup should count how many tasks actually include a consult, then run the same worksheets with no advisor and compare scores.